**Q: We run several Anthropic organizations through Terraform. My understanding is that a rate-limit group keeps the same ID in all of them. True?**

True. In the `anthropic_rate_limits` data source of the Anthropic Terraform provider, the `id` of a rate-limit group is the same in every organization and never changes. It is an opaque identifier, for example `rlg_01VPTCmyiu5ZLsWkcxYG2pY8`, and it appears under the nested attribute for the group's type, such as `items.group.batch` or `items.group.model_group`.

Keep it distinct from the `id` at the top level of each item. That one identifies the rate-limit entry, and it differs per organization. To recognize the same group across your organizations, compare the group `id` rather than the entry `id`.